**Reply to a colleague: can our Managed Agents work read PDFs?**

You asked whether Claude's PDF support needs switching on for Managed Agents, and whether the hosting platform matters. The short answers are no and yes.

There is nothing to enable. PDF support is marked "always on" for Managed Agents, just as it is for the Messages API, and every Claude model can read PDFs. Model choice won't block you.

The platform decides two things: whether Managed Agents appears in the PDF availability listing at all, and whether the PDF has to be a base64 source, which means the file's encoded bytes are sent in the request itself.

Three platforms give you both APIs with all models and list no base64-only restriction. They are the Claude API, Claude Platform on AWS, and Claude Models on Google Cloud (Anthropic managed).

Amazon Bedrock also covers Managed Agents and the Messages API for all models, but it takes base64 sources only. That limit applies to both APIs, so an agent on Bedrock does not get around it.

Two other platforms list PDF support for the Messages API alone: Amazon Bedrock (bedrock-runtime) and Claude Models on Google Cloud (Google managed). All models are covered there, again with base64 sources only, and neither has a Managed Agents entry for PDFs.

Before you go further, send me the full platform name, including the part in parentheses. "Google Cloud" could mean either the Anthropic managed or the Google managed offering, and "Bedrock" could mean either Amazon Bedrock or bedrock-runtime.